**The `message_start` streaming event**

`message_start` is the first event in a Claude API stream, and it contains a Message object with empty content. According to the evaluation in the Claude Cookbook's Retrieval Augmented Generation (RAG) guide, published July 2, 2024, it is followed by content blocks with start, delta and stop events, then `message_delta` events, and finally `message_stop`. Ping events may be dispersed throughout the stream.